`client.beta.files.list` returns the files of a single Claude Managed Agents session when the Ruby call includes two keywords. `scope_id:` holds the session ID, for example `"sesn_abc123"`. `betas:` is an array containing `"managed-agents-2026-04-01"`, the beta name for Managed Agents. The file entries are found in the `.data` attribute of the result.

```ruby
files = client.beta.files.list(
  scope_id: "sesn_abc123",
  betas: ["managed-agents-2026-04-01"]
)

files.data.each { |entry| puts entry.id }
```